Adding, listing and deleting the phone numbers for a Zoom Phone account's customized outbound caller ID are three endpoints with six scope strings between them. The granular-scopes reference in the Zoom plugin, from Anthropic's knowledge-work-plugins repository, gives an `:admin` and a `:master` OAuth scope for each:

```
phone:write:customized_number:admin
phone:write:customized_number:master
phone:read:list_customized_number:admin
phone:read:list_customized_number:master
phone:delete:customized_number:admin
phone:delete:customized_number:master
```